`betas` is an optional argument of the `anthropic_beta_skill` data source, which reads a Skill through the Anthropic Terraform provider. Its type is List of String. The values in the list are sent in the `anthropic-beta` header. They are added to the `betas` configured on the provider itself and do not replace them.

```terraform
variable "skill_id" {
  type = string
}

variable "betas" {
  type = list(string)
}

data "anthropic_beta_skill" "example" {
  skill_id = var.skill_id
  betas    = var.betas
}
```